The office manager of a dental practice keeps appointments in an older desktop program that can be operated only through its buttons, menus and text boxes. She asks whether an AI agent could work inside such a program the way her staff do.

Windows-MCP, a plugin in the Claude marketplace, lists this kind of work under a feature it calls "Seamless Windows Integration." According to its listing, Windows-MCP interacts natively with Windows UI elements, which are the on-screen controls of an application. The listing also says that it opens applications, controls windows and simulates user input. For the practice, those claimed abilities match the steps of a normal task: launching the scheduling program, managing its window and supplying the input that a person would otherwise enter by hand.